Bundle IDs that are registered together lose Claude API access together. Suppose a team enters its Apple Developer Team ID and three bundle IDs in one Claude Console registration for App Attest, the authentication method for iOS and macOS apps calling Claude from the device. Revoking it later covers all three, with no way to undo it. This registration is called an app integration, and it accepts from 1 to 32 bundle IDs.